Two colleagues at a customer-survey company split the permissions between them. One is an Admin of the Claude Console organization, and the other manages the connector's listing on claude.ai. They assume that together they can ask Anthropic to review account creation through their connector.

Sign-up from your connector, a beta feature of Signing in with Claude, requires one Claude account that holds both roles in order to find the connector in the Console and request its review. In the Console organization, the account needs the Admin role. In the claude.ai organization that owns the listing, it needs a role that manages the listing. On a Team or Enterprise plan, use an Owner or Primary owner. The claude.ai Admin role can't manage listings, and a custom role might not work. One of the two colleagues has to hold both roles on a single account.